**Worked Example: Choosing Bounds for Three Consecutive Activity Feed Windows**

A scheduler reads the Compliance API Activity Feed in one-hour windows. Window polling means that each request names a time range, with `created_at.gte` as the lower bound and `created_at.lt` as the upper bound. Each window's `lt` value becomes the next window's `gte`:

| Run | `created_at.gte` | `created_at.lt` |
| --- | --- | --- |
| 1 | `2026-04-20T07:00:00Z` | `2026-04-20T08:00:00Z` |
| 2 | `2026-04-20T08:00:00Z` | `2026-04-20T09:00:00Z` |
| 3 | `2026-04-20T09:00:00Z` | `2026-04-20T10:00:00Z` |

The ranges tile, leaving no gap and no overlap. Run 1 in cURL:

```bash
curl --fail-with-body -sS -G \
  "https://api.anthropic.com/v1/compliance/activities" \
  -H "x-api-key: $ANTHROPIC_COMPLIANCE_ACCESS_KEY" \
  -H "anthropic-version: 2026-10-21" \
  --data-urlencode "created_at.gte=2026-04-20T07:00:00Z" \
  --data-urlencode "created_at.lt=2026-04-20T08:00:00Z" \
  --data-urlencode "limit=5000"
```

**When should run 1 fire?** No earlier than 08:01:00. Activities are queryable within 1 minute of occurring, so `created_at.lt` must sit at least 1 minute in the past. Suppose the job fires at 08:00:10 instead. An activity from 07:59:50 might not be indexed yet, so run 1 misses it. Run 2 starts at 08:00:00 and excludes it, as does every later run. The record is lost to this pipeline permanently, and no error is raised. The 1-minute figure is the documented indexing lag and should not be read as a soft recommendation. Security posture activities can take longer than 1 minute, so 08:01:00 is not a guarantee for them.

**What if run 1 returns `has_more: true`?** The hour might hold more than one page. Repeat the request with the response's `last_id` passed as `after_id`, and continue until `has_more` is `false`. The alternative is to choose a smaller window, such as 15 minutes.